**The Claude Enterprise security center: structure and statuses**

The security center is a page in Organization settings for Claude Enterprise. It compares an organization's Claude settings with Anthropic's recommended configuration across chats, Claude Cowork, and Claude Code, and it gathers the results in one place. Its intended readers are the people who own the organization's Claude configuration: Claude Owners, and the IT and security teams who review how Claude is set up.

The page is organized around controls, the individual settings under review. Controls fall into four groups: Org, chats, Cowork, and Claude Code. Each group carries its own count of controls that passed. A group is not limited to Organization settings, because it also covers settings managed through device management or Claude Code managed settings.

Each control shows its current value, the recommended value where there is one, whether it passed, and where to change the setting. The result is expressed as one of four statuses:

| Status | Meaning |
|---|---|
| Passed | The setting matches the recommendation. |
| Failed | The setting doesn't match; the page says why it matters and where to change it. |
| Not attested | A person needs to confirm the control. |
| Shown for information | The value is reported, not judged. |

Passed has a narrow meaning: it signals agreement with Anthropic's recommended configuration. The security center is guidance, not a guarantee, and neither the page nor its PDF report is a security certification. Results that Claude checks automatically are labeled separately from controls that were confirmed manually, so a reader can tell the two kinds of evidence apart.